`vault_ids` is the session creation parameter in Claude Managed Agents (beta) that provides credentials for the Model Context Protocol (MCP) servers an agent connects to. Its values are IDs of vaults, which are collections of credentials that you register once and then reference by ID. Several SDKs spell the name differently: `vaultIds` in Java, `vaultIDs` in PHP, `VaultIds` in C#, and `VaultIDs` in Go.